**Planning to raise effort for hard turns and lower it for easy ones. Any prompt caching cost on the Claude API?**

There can be. Changing `output_config.effort` between requests can invalidate the messages cache, and on some models it invalidates the tool and system caches too. A conversation that switches effort from turn to turn may therefore lose cache hits on its history, and, depending on the model, on the tool definitions and system prompt as well.

One case isn't a change at all: sending the default effort explicitly is equivalent to omitting the field. A request that leaves `output_config.effort` out and one that states the default value are treated the same, so alternating between those two forms doesn't count as changing the effort.